Brewers at a small craft brewery log each batch by chatting with an assistant built on Claude Opus 5.6. The logging tool takes a list of hop additions, a brew date and an optional dry-hop step. Its developer keeps lengthening the parameter notes to convey the exact shape wanted and would prefer to demonstrate it.

Demonstration is the job of `input_examples`, an optional array of sample inputs in the tool definition sent to the Claude API. The samples are included in the prompt alongside the tool schema, where Claude reads them as patterns for well-formed tool calls. From them it can see how a complex input is structured, which formats to use, and when an optional parameter belongs in the call.

One sample with the dry-hop step and one without would show both cases. Each must be valid according to the `input_schema`.